The `uprof_` prefix marks a user profile ID on Claude Platform. Anthropic assigns this ID when a developer creates a user profile for an end customer, a person or company using Claude through the developer's product. The ID is opaque and holds none of the details that the developer supplied. Creation happens once per end customer, and the developer then sends the ID on every Claude API request made for that customer.